**Four-minute test job, and I don't want to hold up the conversation**

*I thought every `tool_use` had to be answered with the finished output. Still true?*

Not with async tools on the Claude Messages API, which Claude Opus 4.8 and newer models support. Start the job, then answer the call in the next `user` message with a running result, meaning a `tool_result` block whose `status` is `"running"`:

```json
{ "type": "tool_result", "tool_use_id": "toolu_01", "content": "Started job 12. The tests are still running.", "status": "running" }
```

That block leaves the call open, and you send the outcome later in another `tool_result`. The tool has to be a custom tool defined in the request, and `tools` must include the wait tool. Write the loop yourself, because a tool function in the SDK's tool runner can't return a running result.